An IT administrator supporting a team of advisors keeps an inventory of what each add-on lets Claude call, and she needs exact names for the one tied to the team's meetings and files. The Jump connector for Claude, listed in the Claude marketplace, provides nine tools:

```
jump_get_document_content
jump_get_meeting_content
jump_list_documents
jump_list_meetings_beta
jump_search_jump_contact
jump_search_meeting_participants
jump_search_meetings
jump_semantic_document_search
jump_semantic_meeting_search
```

Going by the names, she can sort them into two tools that get content, two that list, three that search contacts, participants or meetings, and two that run semantic search, one over documents and one over meetings. The tool for listing meetings ends in `_beta`, which she copies as written. The set matches the listing's statement that the Jump connector is read-only and that nothing is created, changed or deleted.